**WSL counts as Linux, so Claude Code's charts should work there, right?**

*I run Claude Code inside WSL on my work laptop, and I figured that since it's Linux, I'd get the chart drawing my Mac-using teammate keeps showing off. Nothing shows up.*

WSL is specifically excluded. The built-in charts mod, `cc-plugin-easel`, requires macOS or Linux outside WSL, so your teammate's Mac meets the platform requirement and your WSL setup doesn't. To get the mod, run Claude Code on macOS or on a Linux system that isn't WSL.

There you still need a claude.ai subscription sign-in and Claude Code v2.1.321 or later (v2.1.326 or later for Team and Enterprise). Confirm by searching for `cc-plugin-easel` on the **Built-in** tab of `/plugin`, or the **Installed** tab before v2.1.333.